Subscribers to a rural internet provider have two complaints. Their emailed problems bounce between billing and field repair before reaching the right desk, and the website's chat window gives answers that ignore what they just typed. The developer assigned to "fix support with Claude" first has to see that these are separate jobs.

Claude Platform has two use-case guides on customer support, one for each complaint. The ticket routing guide gives best practices for using Claude to classify and route customer support tickets at scale, which fits the misdirected emails. The customer support agent guide covers building intelligent, context-aware chatbots with Claude to enhance support interactions, which fits the chat window.

The developer should follow ticket routing when the task is sorting requests and sending them onward, and the customer support agent guide when the task is conversing with customers.